**I already know exactly which plugin our former teammate shared, and I'd rather get rid of it. Must I go through the list of former members?**

You can go straight to the item. In a Claude Team or Enterprise organization, an Owner can open a former member's shared item from the **Inventory** tab of **Plugins & skills**, or from the **Plugins** page, in **Organization settings**. On the item's page, select **Stop sharing** or **Delete**.

The other route is the notice on that same tab or page, which shows how many former members still share items. Selecting **Review** there lists the former members, and it lets you stop sharing a single item or all of one person's items at once.